Flight search and price comparison are available from Claude to eligible users only, with the comparison done through a feature called Shopping. Both belong to the Parallel plugin, whose marketplace listing mentions them alongside its main work of searching the web and reading or scraping public pages.